# Adapting the GitHub Assistant Agent to a Slack MCP Server in Go

The Go SDK's MCP (Model Context Protocol) example for Claude Managed Agents (beta) creates an agent called "GitHub Assistant". It runs on `claude-opus-5-6` and declares GitHub's server under the name `github` at `https://api.githubcopilot.com/mcp/`. Pointing the same pattern at Slack's server takes three edits.

**Edit 1: the declaration.** Replace the name and URL in `MCPServers`.

**Edit 2: the toolset link.** `MCPServerName` in the `OfMCPToolset` entry refers to the declared server by name, so it changes together with `Name`.

```go
agent, err := client.Beta.Agents.New(ctx, anthropic.BetaAgentNewParams{
    Name:  "Slack Assistant",
    Model: anthropic.BetaManagedAgentsModelConfigParams{ID: "claude-opus-5-6"},
    MCPServers: []anthropic.BetaManagedAgentsURLMCPServerParams{{
        Name: "slack",
        URL:  "https://mcp.slack.com/mcp",
    }},
    Tools: []anthropic.BetaAgentNewParamsToolUnion{
        {OfMCPToolset: &anthropic.BetaManagedAgentsMCPToolsetParams{
            MCPServerName: "slack",
        }},
    },
})
if err != nil {
    panic(err)
}
```

**Edit 3: the vault.** No Slack token appears above, because MCP credentials never go into the agent definition. They live in a vault, the credential store that a session attaches. Add a credential for `https://mcp.slack.com/mcp` to a vault, then pass that vault when the session starts:

```go
VaultIDs: []string{vault.ID},
```

Suppose the agent later declares both GitHub and Slack, with their credentials kept in separate vaults. `VaultIDs` in `anthropic.BetaSessionNewParams` is a `[]string`, so the session lists both:

```go
VaultIDs: []string{githubVault.ID, slackVault.ID},
```

Create the agent once during setup and store `agent.ID` for later sessions.